The vendor's final action completes either outcome of an approval that a company gets from Anthropic through a vendor's link. For the data retention exemption, which runs Covered Models (models that require data retention) under the vendor's Legacy ZDR, the vendor moves the company's requests, and the exemption applies only from then. For Enterprise Frontier Safeguards (EFS, in beta), available if the vendor supports it, the vendor connects the company's bucket and key and turns EFS on in its product.